An orthopedic billing specialist has a spine surgery claim that the insurer turned down, and across town a reviewer at that insurer has a queue of such disputes. Anthropic's healthcare solutions page says Claude serves both sides of insurance claims appeals processing: it helps providers build stronger appeals and helps payers process them faster. Its sample appeal review, using illustrative data, covers a lumbar spinal fusion L4-L5 denied under codes MN-401 and MN-403. Claude identifies the gap, a missing procedure note for the third epidural steroid injection, then checks each policy criterion against evidence, such as 18 physical therapy sessions against a requirement of at least 12. It recommends approving the appeal, and the footer reads "Generated by Claude | Requires reviewer sign-off before member notification." The reviewer still signs off before the member hears anything.